**I do month-end variance work and often need to see what changed between two versions of something. Does the Aleph plugin give Claude any tools for comparing versions?**

It lists two. Aleph, the FP&A (financial planning and analysis) plugin in the Claude Marketplace, includes `compare_spreadsheet_versions` and `compare_table_versions` among the tools it offers Claude. As the names indicate, one is for spreadsheet versions and the other for table versions.

Alongside them, the listing shows three other tools whose names describe editing actions: `apply_template`, `clear_spreadsheet_range` and `copy_or_move_block`. All five appear in the same tool list on Aleph's marketplace page, which says Aleph connects Claude to your live finance data.